Rules and grants in your own authorization service decide which actions are allowed when that service replaces the built-in roles of self-hosted Claude Managed Agents. For the 0.20.0 upgrade they should carry two sets of action names. Add the new names before upgrading the servers; searching the documentation in the new archive for `authorizer@v1` leads to the table of names. Retain the old names while a rollback remains possible, because the old release still uses them. If the service or its proxy checks the `X-Cma-Extension-Interface` header, make it accept both versions.